**Which access path needs which setup**

An Anthropic account and API key are what Anthropic's direct API uses for access to Claude. A configured AWS CLI together with an installed Bedrock SDK belongs to a separate path, the Bedrock API. Mixing them up is a substantive error: in the Claude Cookbook RAG guide's evaluation of July 2, 2024, an answer that listed the account and API key steps for Bedrock integration was marked incorrect because it missed the AWS-specific components.